To connect a Claude Code OpenTelemetry trace to an API event through `client_request_id`, the UUID that Claude Code generates and sends in the `x-client-request-id` header, use the final attempt's value, because that is the one the trace keeps. A cancelled request is the exception to this rule. The trace span that holds the value is `llm_request`.